**I'm logging `input_tokens` and `output_tokens` from Claude API responses, expecting code runs to be folded in there. Am I missing something?**

Yes, code execution tool usage has its own field. Inside the response's `usage` object there is a `server_tool_use` object, and its `code_execution_requests` value tracks code execution:

```json
{
  "usage": {
    "input_tokens": 105,
    "output_tokens": 239,
    "server_tool_use": {
      "code_execution_requests": 1
    }
  }
}
```

Add `usage.server_tool_use.code_execution_requests` to your logs next to the two token counts. When code execution is billed, which happens in requests without `web_search_20260209` or `web_fetch_20260209` (or later versions), the charge is based on execution time and is tracked separately from token usage.